**Q: Claude looked at a file through a shell command instead of the Read tool. Does Claude Code count that as having read it before an overwrite?**

It can. With some models and files, Claude Code's Write tool requires Claude to read an existing file in the current conversation before overwriting it. Claude Opus 4.6, Claude Haiku 4.5, and older models always need this, and Jupyter notebooks need it on every model.

Viewing the file with Bash, the tool that executes shell commands, can also meet that requirement. It isn't unconditional, though. A Bash view counts under the same rules that Claude Code applies to the Edit tool, so Write and Edit follow one set of rules on this point.